**`mcp_servers` plus `mcp_toolset`: one connection, two entries**

`mcp_servers` and `mcp_toolset` work as a pair when a Claude Managed Agents (beta) agent is created. The first holds a Model Context Protocol (MCP) server's `type`, `name` and `url`. The second is an item in `tools` that points back to that server through `mcp_server_name`.

```json
{
  "mcp_servers": [
    { "type": "url", "name": "github", "url": "https://api.githubcopilot.com/mcp/" }
  ],
  "tools": [
    { "type": "mcp_toolset", "mcp_server_name": "github" }
  ]
}
```

The value `github` has to be the same in both places. If either entry lacks its partner, the API rejects the agent definition.